The AWS account is the unit that you link when an Anthropic program should apply on Amazon Bedrock. Linking proves to Anthropic that you administer the account, and the programs that your organization is approved for can then apply to it. The link grants no approval by itself. Two offerings change where the process begins: for Enterprise Frontier Safeguards (EFS) or zero data retention (ZDR) on Amazon Bedrock, start the link from AWS. If the ZDR is for your company's own use, ask your Anthropic account team how to start.